**Four notices for a litigation hold**

Starting a hold, reminding people of it, changing it and ending it each have their own type of notice. The initial notice goes to custodians, those who must preserve material. A reminder or periodic reaffirmation repeats the hold, a modification covers a change of scope, and a release lifts it. These four are the sub-categories under Discovery Holds (Litigation Holds) in `/legal-response`, the skill in Anthropic's Legal Productivity Plugin that generates responses from configured templates.